**Q: We'll probably either move the app as is or just buy a product to replace it. So the code-modernization plugin is useless to us?**

Only partly. According to its README, Anthropic's code-modernization plugin for Claude Code treats those two options as Rehost (move as is) and Replace (buy a product). Neither changes any code, so none of the plugin's build commands (`modernize-uplift`, `modernize-transform` or `modernize-reimagine`) applies. The README also says the analysis is still useful for both. That analysis comes from the earlier steps, such as the assessment of inventory, complexity, debt and security, the map of dependencies and data flow, and the extracted business rules.